**Questions about suggestions in the Claude Code input box**

**I use Claude Code on Amazon Bedrock. Why do I see no grayed-out prompt predictions even with `promptSuggestionEnabled` set to `true`?**
Those predictions, called prompt suggestions, depend on a claude.ai or Console account with telemetry on. The key has no effect on Amazon Bedrock, Google Cloud's Agent Platform, or Microsoft Foundry, and the same holds when telemetry is turned off, such as by `DISABLE_TELEMETRY`. In those setups only `CLAUDE_CODE_ENABLE_PROMPT_SUGGESTION=1` enables them.

**How do I include git-ignored files when I type `@`?**
Set the Boolean `respectGitignore` to `false` in any settings file. The `@` file picker then includes files that match `.gitignore` patterns.

```json
{
  "respectGitignore": false
}
```

**The key is at its default of `true`. Why did an ignored file still show up?**
With `true`, the picker's search skips untracked files that match `.gitignore` patterns. It can still suggest an ignored file in some cases, such as when you type a path that starts with `./`.

**I changed Respect .gitignore in file picker in `/config`, and the picker behaves as before. Why?**
That toggle writes `respectGitignore` to `~/.claude.json`, and Claude Code falls back to that value when no settings file sets the key. Check your user (`~/.claude/settings.json`), project (`.claude/settings.json`), local (`.claude/settings.local.json`), and managed settings for a `respectGitignore` entry.